**Decision guide: what to do when a Claude API response stops at `max_tokens`**

With thinking, Claude reasons before it answers, and that reasoning shares the `max_tokens` limit with the answer text. A `stop_reason` of `max_tokens` means the two together reached the limit. A value sized for the answer alone is often too small once Claude thinks about a hard request.

**Did the request need the reasoning?**

- *Yes.* Raise `max_tokens`.
- *No.* Lower effort, the setting to adjust when Claude reasons more or less than a request needs. Thinking is billed as output, so lowering effort is also the step to take when costs rise after a move to Claude 5 or later models, which think by default. Compare `usage.output_tokens_details.thinking_tokens` before and after the change.

**Did thinking use the entire limit?**

Resumable Messages lets Claude continue the same reasoning in another request.

**Did the SDK reject the higher value?**

A Claude SDK can refuse a request that could run longer than 10 minutes without streaming. The threshold depends on the SDK. Stream the request instead, and use the SDK's helper to collect the final message.

**Is the thinking block empty as well?**

On Claude Opus 5.6 and Claude Sonnet 5.6, a thinking block can have no text even when `display` in the `thinking` parameter is `"summarized"`. The stop reason shows whether the output limit cut the reasoning off or whether a refusal did. These two models can also return an empty block in a response that ends normally, so read the stop reason before concluding that the limit was involved.